`documents[]` in the `k12-lesson-plan-creation` skill's `lesson.json` is the array where Claude composes each page. Every entry is a full page, with `meta` and `theme` optional:

```
{id, audience: teacher|student, eyebrow, title, meta?, theme?, sections[{heading, blocks[]}]}
```

A `heading` is the title of one of the page's `sections`, while a block's `label` is a short lead-in that should not repeat that heading. A document may also carry `"orientation": "landscape"` for a wide handout. Without it the page is portrait. Design pages are laid out that way, but the Word renderer ignores the setting.